**Q: Our cloud admin asked what exactly to grant me for the EFS application. We run Claude Models on Google Cloud (Anthropic managed). What do I tell her?**

Request `roles/claude.admin` on the Google Cloud project whose Claude organization will apply for Enterprise Frontier Safeguards (EFS, in beta). That role is what lets you open the Console from Google Cloud. There may be a second request to make. If your company has already linked Claude organizations in the Verification Portal, Anthropic's site for applying to programs, you also need the Organization Admin role in each of them. These requirements are for the Anthropic managed offering; on the Google managed one, access goes through your Anthropic account team.